An operations engineer at a logistics firm opens the bucket that holds the company's agent conversations and finds dozens of small files per conversation where he expected one. He suspects a bug, but this is the design of `S3SessionStore`, the reference S3 adapter for storing transcripts in the Claude Agent SDK for TypeScript. It keeps each transcript as JSONL part files:

```
s3://{bucket}/{prefix}{projectKey}/{sessionId}/part-{epochMs13}-{rand6}.jsonl
```

Every call to the adapter's `append()` writes a new part, and `load()` lists the parts, sorts them and concatenates them.

Ordering relies on the client-side wall clock, so several writers with more than 1 second of clock skew may produce out-of-order results; NTP or a single writer per session avoids that. Past 1000 parts, `load()` still paginates correctly, but latency grows linearly, so periodic compaction is worth considering. The adapter is reference code, not maintained for production.